One agent serves every branch of a public library network, posting event reminders to each branch's Slack. The first design cloned the agent per branch, on the assumption that a branch's token had to be written into the agent's configuration.

Claude Managed Agents separates the two. The agent declares an MCP server by name and URL, with no authentication. The token lives in a vault, a credential container. Each MCP OAuth credential states which server it is for through `mcpServerUrl`, and a session receives the credential by attaching the vault. In the Anthropic Java SDK's beta API:

```java
// On the agent builder
.addMcpServer(BetaManagedAgentsUrlMcpServerParams.builder()
    .name("slack")
    .url("https://mcp.slack.com/mcp")
    .build())

// On BetaManagedAgentsMcpOAuthCreateParams.builder()
.mcpServerUrl("https://mcp.slack.com/mcp")

// On SessionCreateParams.builder()
.addVaultId(vault.id())
```

The library keeps a single agent and picks the branch's vault each time it starts a session.